How recent is the knowledge of the verification-gated model that Anthropic released on September 1, 2026? Its training data runs to June 2026, and its knowledge is at its most extensive and reliable through that same month, a date known as the reliable knowledge cutoff. Claude Opus 5.6 and Claude Sonnet 5.6 have a later reliable knowledge cutoff, October 2026. The model with June 2026 for both dates is Claude Mythos 5.1.